**The `<use_parallel_tool_calls>` prompt**

Adding `<use_parallel_tool_calls>` to a prompt can bring the already high parallel tool-calling success rate of Claude's latest models to about 100 percent. On Claude Fable 5.1 in long agent loops, send it as a turn-scoped system message following each round of tool results.

```text
<use_parallel_tool_calls>
If you intend to call multiple tools and there are no dependencies between the tool
calls, make all of the independent tool calls in parallel. Prioritize calling tools
simultaneously whenever the actions can be done in parallel rather than sequentially.
For example, when reading 3 files, run 3 tool calls in parallel to read all 3 files into
context at the same time. Maximize use of parallel tool calls where possible to increase
speed and efficiency. However, if some tool calls depend on previous calls to inform
dependent values like the parameters, do NOT call these tools in parallel and instead
call them sequentially. Never use placeholders or guess missing parameters in tool
calls.
</use_parallel_tool_calls>
```